**Review Comments: Draft Contributor Guide for MCP SEP-3398**

These comments review a draft that explains SEP-3398, the Model Context Protocol (MCP) Process proposal accepted on 2026-10-14.

> "Every proposal needs Working Group approval first."

Incorrect. The group approval stage applies to proposals sponsored by a Working Group. Proposals sponsored by the Core Maintainer group may proceed straight to upstream submission.

> "Core Maintainer sponsorship is a lighter review."

Please remove this. It is the direct route for process changes, cross-group proposals and topics lacking an established Working Group, but relevant Working Groups are consulted and the review and acceptance requirements match. Both routes use the seasonal Core Maintainer review window, and the named sponsor answers for status and implementation duties.

> "SEP-1850 is superseded, so we will edit old SEPs."

Only its sponsorship and scheduling portions are updated. State that canonical upstream PRs, PR-based numbering, sponsor-managed statuses and finalization requirements continue. Final SEPs are historical records, so revise the current guidance and leave them alone.

> "SEP-3398 needs conformance tests and new release tooling."

Neither is required. Process SEPs are exempt from protocol conformance-test requirements, and existing tooling can keep handling publication.

> "Merging this guide makes SEP-3398 Final."

Updated SEP and Working Group guidance is only one prerequisite. The others are release-cycle documentation and the first calendar with exact UTC deadlines and review meetings, the public queue at `voting.modelcontextprotocol.io/p/seps` and the SDK readiness summary with assigned maintainers, recorded initial release-manager appointments, and a published release checklist.